**Can the Claude apps gateway tell our internal proxy who made each request?**

*We run our own proxy for model traffic and want to put the Claude apps gateway in front of it. My worry is that the proxy won't know which developer is behind each call. Is there a way to pass that along?*

Yes. An upstream is an entry in `gateway.yaml` that says where the gateway sends inference. On a `provider: anthropic` upstream, `base_url` can point at a proxy you run instead of the Anthropic API. Add `forward_user_identity: true` to that upstream and the gateway identifies the developer behind each request, which lets your proxy attribute spend per person. The setting defaults to `false`, and the gateway must run Claude Code v2.1.233 or later. Use it only with a proxy you operate, because developer emails go to that server.